`UpdateAccountTelemetryDestination` authorizes `POST /v1/organizations/telemetry_destinations/{id}` on Claude Platform on AWS. On that same path, `GET` needs `GetAccountTelemetryDestination` and `DELETE` needs `DeleteAccountTelemetryDestination`, while `POST /{id}/test` needs `TestAccountTelemetryDestination`. The collection path uses `CreateAccountTelemetryDestination` for `POST` and `ListAccountTelemetryDestinations` for `GET`. These six `aws-external-anthropic` IAM actions are CloudTrail Management events and are account-scoped, so grant them with `Resource: "*"`; a workspace ARN has no effect. Give the create and update actions only to principals trusted with telemetry from every workspace and region.